`googlecloud.NewClient()` creates the Go SDK client for Claude Models on Google Cloud (Anthropic managed), the Anthropic-run Claude API that you reach through a Google Cloud project. The client is in beta. It resolves Google credentials and builds the base URL from the project, location and workspace ID. Fetch the package that contains the function with this command:

```bash
go get github.com/anthropics/anthropic-sdk-go/v2/googlecloud
```